**Claude for Government Web: browser access removed**

Claude for Government Web lost its browser access in release 2026.11.02.1 of Claude for Government. The removal included its sign-in page and saved links to chats. With the same release, an agency's Claude for Government address was changed so that it opens the web portal.